**Every project for you, or one repository for the team**

Two common needs call for different ways of adding an MCP server to Claude Code, and the default, local scope, meets neither because it covers only you in one project. A developer who wants Claude to have a server's tools in every project she opens should run `claude mcp add` with `--scope user`. A team that wants the tools available to each person who clones its repository should run the command with `--scope project`. The scope is fixed once the server is added; changing it means running `claude mcp remove` and adding the server again.